At a university research office, Dele's proxy turns away any request that carries headers or body fields it does not recognize, and it answers with a status code of its own choosing. He figures the worst outcome is that one tool-related feature goes missing for the few analysts who use it.

With Claude Desktop on 3P (third-party), the damage can be wider. The proxy is the LLM gateway that sessions send their requests to, and it must accept the tool search headers and fields. These affect MCP tool search. The status code of a refusal also matters: if the gateway refuses them with a status other than 400 or 422, every message is affected, not only tool search. Dele should configure the gateway to accept those headers and fields, and check this before he rolls Claude Desktop out to the office.